Platform restrictions form one group in the Zoom plugin's error-code reference for the Zoom Meeting SDK for Web. The Claude plugin lists five:

- `3603` NOT_SUPPORT_WEBCLIENT: web join is not allowed; an admin must enable the web client.
- `3608` TSP_NOT_SUPPORT: TSP audio is not supported on web; use computer audio or phone.
- `3611` USE_DESKTOP_OR_MOBILE: browser join is disabled; use the Zoom desktop or mobile app.
- `3620` EMAIL_BLOCKED: the email is blocked by an admin; contact the account administrator.
- `3621` NO_RESPONSE_FROM_WEB: server timeout; retry the request.